# Troubleshooting the MCP Inspector container

These entries apply to the MCP Inspector running from `ghcr.io/modelcontextprotocol/inspector` in Docker.

**You need the session token and do not have it.** Read it from the container logs. To fix its value ahead of time, start the container with `-e MCP_INSPECTOR_API_TOKEN=<value>`.

**You want the Apps tab but published only `6274`.** An MCP App's UI is served from a separate sandbox port, `6275`, which must also be published. An app that declares `_meta.ui.domain` needs `6278` as well. The browser receives the in-container port number, so map each port to the same number on the host:

```bash
docker run --rm -p 127.0.0.1:6274:6274 -p 127.0.0.1:6275:6275 \
  ghcr.io/modelcontextprotocol/inspector
```

**Saves fail with `EACCES`.** Check whether a host directory, rather than a named volume, is bind-mounted at `/home/node/.mcp-inspector`. Such a directory retains its host ownership. On Linux, add `--user "$(id -u):$(id -g)"` or `chown` the directory to uid `1000`.

**The Inspector will not read or write its secrets file.** It refuses, instead of dropping back to plaintext, when the key file is missing, unreadable or empty, or when `MCP_INSPECTOR_SECRET_KEY` and `MCP_INSPECTOR_SECRET_KEY_FILE` are both set. The log and the footer of the settings dialogs state the reason.

**The key file is unreadable under Docker Compose.** Without Swarm, a Compose secret is a bind mount that preserves the host file's owner and mode, so a `0600` key file has to belong to uid `1000`. On a Linux host where your uid differs, change the owner and leave the mode alone:

```bash
sudo chown 1000 ~/.config/mcp-inspector/secret-key
```